**Planning for the attempt that gets through**

A support agent built on Claude Managed Agents (beta) with `claude-sonnet-5-5` reads tickets, and one ticket instructs it to cancel all open orders. The model has inherent resilience to such instructions, yet a deployment cannot treat that behavior as a security control. What contains the damage if the instruction succeeds is an approval step for risky actions, the smallest tool set, and separation between untrusted input and powerful tools. Steering an agent through hidden instructions in what it reads is called prompt injection.